An on-call engineer at a publishing startup sees the same failure in the logs each time the article generator tries to resume an unfinished draft: a 400 error from the Claude API. A teammate suggests trying each of the newer models until one works.

Switching among current models will not help. The failing requests end with an assistant message containing the half-written draft, a technique called prefill continuation. Claude Opus 5.5, Claude Sonnet 5.5, Claude Fable 5.1 and Claude Haiku 5.5 all return a 400 for a request that ends with an assistant message. Only the legacy Claude Haiku 4.5 accepts one.

The fix on a current model has two parts. The engineer can raise `max_tokens`, the output limit for one request, since current models accept up to 128K output tokens. For anything still cut off, a new user turn such as "Continue exactly where you left off." replaces the prefill.